The operations lead at a design agency wants staff to use only a few add-on tools in Claude Desktop, plus one tool that the agency built itself.

On Team and Enterprise plans, Owners and Primary Owners manage team access to desktop extensions (single-click packages of local MCP servers) with two controls. The first enables or disables public desktop extensions according to the organization's security standards, and an allowlist determines which specific extensions members can access. The second uploads custom desktop extensions so the team can install them with one click. Together they let the organization keep only the extensions it needs and remove the rest. One caution applies: enterprise policy controls set at the user-machine level override these in-app controls.